**Upgrading the Agent Sandbox controller: three steps**

The Agent Sandbox controller creates the pods for self-hosted Claude Managed Agents sandboxes on Kubernetes. Before moving to a new version of it:

1. Compare its ClusterRoles and bindings with those of the version you run.
2. Read its release notes for changes to `SandboxTemplate`, `SandboxClaim`, `Sandbox` and the network policy that the controller manages.
3. Upgrade a cluster that serves no sessions first, run the `preflight` check there, and run one session.